Sam works at an agency where outgoing API calls go through a company proxy. He needs Claude Code to send its requests there, and he wonders whether anything he relies on will stop working afterward.

`ANTHROPIC_BASE_URL` is the Claude Code variable for this job. It overrides the API endpoint so that requests are routed through a proxy or gateway:

```bash
export ANTHROPIC_BASE_URL="https://proxy.example.com"
claude
```

There is a trade-off to plan for. Claude Code's Remote Control feature is disabled whenever `ANTHROPIC_BASE_URL` points at a host other than `api.anthropic.com`. This matches how Remote Control behaves on Amazon Bedrock, Google Cloud's Agent Platform, and Microsoft Foundry, where it is also disabled. Because `proxy.example.com` is a different host, Sam's sessions through the proxy run without Remote Control. A value exported this way lasts for that terminal session only.